**Suppose an organization stores data outside the US and is also approved for CMEK. Does adding to a Claude Tag Bundle return `503` or `400`?**

It returns `400` `cmek_not_ruled_out`. In the Claude Tag API (beta, Claude Enterprise organizations only), the first matching restriction determines the response, in this order:

1. Restricted compliance configuration, such as zero data retention
2. Uses a customer-managed encryption key (CMEK)
3. Approved for CMEK, or a setup in which Anthropic cannot rule out such a key
4. Stores data outside the US
5. Not enabled to run Claude's sessions in the cloud

CMEK approval is third and data location is fourth, so the `503` for data outside the US doesn't apply here.